`output_config.effort` is the setting that reduces thinking on a Claude model that always thinks, such as Claude Sonnet 5.6. Drop the `thinking` parameter from the Claude API request, which selects adaptive thinking, and choose a lower effort level, for example:

```json
{"output_config": {"effort": "low"}}
```

Lower effort minimizes thinking on these models without turning it off. An application that needs it fully off must use a model that can turn off thinking.